`source_type` records how a group was created. It is a string field in the object that the Claude API returns from Get Compliance Group, `GET /v1/compliance/groups/{group_id}`, and it takes one of two values: `direct` or `scim`. In a sample response for a group named "Engineering Team", the field is set to the second value:

```json
"source_type": "scim"
```